`.claude/settings.json` and `.claude/settings.local.json`, Claude Code's project and local settings files, can't configure a corporate launcher. Claude Code ignores `CLAUDE_CODE_PROCESS_WRAPPER` in either file and writes a warning to the debug log. It never reads the `processWrapper` key from them. The reason is that a file committed to a repository must not be able to put a binary in front of every Claude Code process on the machine. The launcher path belongs in `~/.claude/settings.json` or in managed settings.